**A morning summary nobody has to request**

Each weekday, Fatima, who runs a small homeware web shop with one developer, types the same request to get yesterday's orders summarized. She asks whether it could happen on its own.

Her developer points to deployments in the Claude API's Managed Agents beta. Anthropic's example response for List Deployments (`GET /v1/deployments`) shows nearly this case: a deployment named "Daily order report", described as "Compiles yesterday's orders into a report every weekday morning." Its cron schedule is `0 9 * * 1-5`, and the instruction sits in `initial_events` as a `user.message` event:

```json
"initial_events": [
  {
    "content": [
      {
        "text": "Compile yesterday's orders into report.md.",
        "type": "text"
      }
    ],
    "type": "user.message"
  }
]
```

Listing deployments lets the developer read both the schedule and the message text of each one.